Being a Claude Enterprise organization is the condition for removing a User from an RBAC Group through the Claude API. Other organizations do not have this option, because the call, named Remove RBAC Group Member, sits in the RBAC Groups API, and that API is offered to Claude Enterprise organizations only. A developer who plans to script `DELETE /v1/organizations/rbac_groups/{rbac_group_id}/members/{user_id}` therefore needs an Enterprise organization, and needs a target group whose source type is not `"scim"` (provisioned by an identity provider).